# How to Read an MCP Resource (Protocol Version 2026-07-28)

A resource in the Model Context Protocol (MCP) is read-only data that a server exposes at a URI. These steps fetch one and put it to use in an AI application.

**1. Send a `resources/read` request.** Put the URI in `params.uri`. The `_meta` object carries the protocol version, the client's name and version, and the client's capabilities.

```json
{
  "jsonrpc": "2.0",
  "id": 2,
  "method": "resources/read",
  "params": {
    "uri": "calendar://events/2027-06",
    "_meta": {
      "io.modelcontextprotocol/protocolVersion": "2026-07-28",
      "io.modelcontextprotocol/clientInfo": {
        "name": "example-client",
        "version": "1.0.0"
      },
      "io.modelcontextprotocol/clientCapabilities": {
        "elicitation": {}
      }
    }
  }
}
```

**2. Parse the result.** The data arrives in the `contents` array, where the item in this example has a `uri`, a `mimeType` and a `text` value. The server names itself under `io.modelcontextprotocol/serverInfo`.

```json
{
  "jsonrpc": "2.0",
  "id": 2,
  "result": {
    "resultType": "complete",
    "contents": [
      {
        "uri": "calendar://events/2027-06",
        "mimeType": "application/json",
        "text": "{\"busy\":[{\"startDate\":\"2027-06-03\",\"endDate\":\"2027-06-04\"}]}"
      }
    ],
    "ttlMs": 60000,
    "cacheScope": "private",
    "_meta": {
      "io.modelcontextprotocol/serverInfo": {
        "name": "calendar-email-server",
        "version": "1.0.0"
      }
    }
  }
}
```

**3. Apply the two caching hints.** The `ttlMs` field states, in milliseconds, how long the client may regard the result as fresh, so `60000` allows one minute. When `cacheScope` is `"private"`, caches must not share the result across authorization contexts.

**4. Decide what the model sees.** That choice belongs to the application, which has direct access to the data. It can pick out the relevant portions, search the data with embeddings or keywords, or pass the raw content straight to the model. A short calendar entry like this one could be passed along whole, which lets the model check the user's availability for June 2027.